A database administrator maintains a single routine so long that nobody dares edit it, and she wonders whether other companies are stuck the same way. The migration requests that reach LG CNS, LG Group's IT services arm, suggest that they are. Customers need stored procedures over 10,000 lines long moved to a modern database, or Oracle Forms screens rebuilt in React. Many need to retire MiPlatform, proprietary UI platforms that dominated Korean enterprise IT two decades ago and have now reached end of service. The engineers who understand these systems are scarce and the documentation is thin. Hyosup Bae, Director and Head of Build Center at LG CNS, explained why such work stalls: "From the customer's perspective, modernization is clearly necessary, but cost, timeline, and quality risks make it difficult to initiate."